`DELETE /v1/organizations/telemetry_destinations/{destination_id}/workspaces/{workspace_id}` in the Claude API removes a workspace from a telemetry destination's workspace list, and it accepts archived workspaces as well as active ones. Pass the archived workspace's ID (`wrkspc_...`) as `workspace_id` and the destination's ID (`tdst_...`) as `destination_id`. The workspace still has to be on the destination's list; if it isn't there, the API answers with 404.